In Anthropic's Claude Code Migration Kit, `prompts/03-stress-test.md` requires Claude to set the model explicitly on each subagent call. Translators and the pilot implementer run on `[implementer model]`. Reviewers and the diff inspector run on `[reviewer model]`. Fixers also use `[implementer model]`, unless the Model plan signed off at the feasibility gate says otherwise. A subagent that inherits the session's default model is a deviation, and Claude must log it.